**I'm new to all this. I use Airmail on my Mac and heard it can be hooked up to Claude. What would Claude actually be able to do once they're connected? Only read my mail?**

Reading is one part of it. Airmail MCP connects Claude to the Airmail email client for macOS, and the Airmail listing in the Claude marketplace describes three areas of work. With email, Claude can read, search, compose and organize messages. For scheduling, it can manage calendars and reminders. Contacts are the third area, where the listing names one action, searching. In practice that covers requests such as finding a message, drafting a new email or looking up a person in your contacts.